Two engineers at a logistics firm are arguing about a shortcut. Their MCP server has one catch-all `api_request` tool with a `method` parameter, and one of them says it hardly matters because they only expect the default label in the Claude connector directory.

The shortcut does not hold. Every MCP server in the directory must meet the review criteria in Anthropic's connector pre-submission checklist, whether it carries the Community label or the Verified label. Community is the default approval after an automatic policy scan, and Verified follows a slower review with functional tests, but the criteria are the same for both.

A single tool that accepts both safe HTTP methods such as GET and unsafe ones such as DELETE is rejected. The engineers need to split `api_request` into a read-only tool and one or more write tools before submitting.